**Q: Who should own our company's shared Claude plugins?**

Anthropic's article "The path to an AI-native SDLC" says shared plugins need clear owners, and it suggests two or three engineers drawn from different teams. Their job is to approve the content and keep it current. At minimum, the article advises giving one person authority over settings and plugins. Distribution doesn't have to rely on each developer, because managed settings can install the plugins for everyone. The advice applies when an organization expands its AI-native software development lifecycle beyond the first teams and moves private laptop setups into shared skills, plugins and managed settings.